Authenticating Claude Code with an API key or a Console sign-in isn't enough for the cloud session commands `claude --cloud` and `claude --teleport`, which only accept a claude.ai account. Stored account details that have gone stale fail too. To recover, run `claude auth login` in your shell, or `/login` within a session that is already running, and try the command again. The failure can read `Unable to get organization UUID`, `Cloud sessions need a claude.ai sign-in.`, or `Cloud sessions aren't available with this Console sign-in.`